The letter-approval setting is what the ip-legal plugin's cold-start-interview skill (anthropics/claude-for-legal) calls "the single most important setting in this plugin." Its stated reason is that "sending a C&D starts a fight," a C&D being a cease-and-desist letter. The interview has the user confirm the approver for each letter type. It also tells the user that when the cease-and-desist skill is asked to draft a letter, the draft is run through the named approver and waits for sign-off before it goes anywhere.